The request body is where Claude Platform OAuth (beta) credentials go on calls to the pushed authorization request (PAR), token and revocation endpoints. You can encode it as JSON or as `application/x-www-form-urlencoded`, provided the `Content-Type` header agrees with your choice. Other locations fail. `auth.claude.com` rejects credentials placed in the URL's query string. It also takes no credentials from an HTTP Basic `Authorization` header, and the presence of that header can lead the PAR endpoint to refuse the request.